The manager of one site in a multi-plant company worries that an assistant's reports will mix in orders and stock from the other sites. The Claude for Manufacturing plugin handles this through scope, which it says works differently in its two ERPs. Oracle NetSuite scopes by subsidiary and location. Infor M3 scopes by facility and warehouse, while company and division come from the signed-in user. For her M3 site, the plugin requires every pull to be filtered by the facility and warehouses recorded in the plant profile's `### ERP scope`, and by the date window as well. Its rule is "Never an unfiltered search." What she should check is that `### ERP scope` lists her facility and warehouses.